**Microsoft Entra ID identities that can call Foundry**

Microsoft Entra ID gives a self-hosted Claude Managed Agents server three possible identities for Microsoft Foundry calls when `ANTHROPIC_FOUNDRY_API_KEY` is unset: a service principal, a workload identity on Azure Kubernetes Service, or a managed identity. Whichever one the server gets its token for needs an Azure role on the Foundry resource, and that role must allow calls to the resource's model deployments. For a service principal, set `AZURE_TENANT_ID`, `AZURE_CLIENT_ID`, and `AZURE_CLIENT_SECRET`.